After adding an `Edit` deny rule for a folder of generated files, an administrator named Priya wants to see how often Claude Code gets stopped from changing them. Her chart of rejected edits barely moves, although developers say the rule fires regularly.

Her chart uses Claude Code's OpenTelemetry metric `claude_code.code_edit_tool.decision`. This counter increments on permission decisions for three tools: Edit, Write and NotebookEdit. It counts more than a person's answers to a prompt, because decisions made by a permission mode, a rule or a hook are included as well.

There is an exception, and it explains her flat line. Most Edit and Write calls that a `Read` or `Edit` deny rule refuses do not increment the counter. Priya can use the metric to follow edit decisions in general, but it will undercount refusals from those deny rules.